Marisol manages operations at a logistics firm on a Claude Team plan, where she is an Owner. The weather-data service her dispatchers use runs a remote MCP (Model Context Protocol) server and issued the company a single key. Nobody has an individual login there.

The **API key** option in Claude's **Add custom connector** dialog matches this setup. Marisol enters the key once, and Claude stores it as the connector's credential. Everyone who uses the connector shares that same key.

The dialog has more than one form, and hers might not offer **API key**. In that case she chooses **No sign-in** and adds the key under **Request headers**, where Claude keeps fixed values that it sends on every request to the server. If the dispatchers ever needed their own separate accounts at the service, OAuth would be the choice instead.